The LSEG Connector, London Stock Exchange Group's entry in the Claude marketplace, lists 20 tools. They include pricing tools such as `fx_spot_price` and `bond_price`, curve tools such as `credit_curve`, volatility surface tools such as `equity_vol_surface`, and fixed income tools such as `fixed_income_risk_analytics`. Consensus, macroeconomic, company fundamentals and headline tools also appear, under the names `qa_ibes_consensus`, `qa_macroeconomic`, `qa_company_fundamentals` and `insight_headlines`.